The trace writer, the part of an eval runner that records each conversation, decides how transcripts look in the claude-api skill's full report viewer. With the right format, the Transcripts tab shows a collapsible card for the system prompt, separate bubbles for user and assistant turns, and individual cards for tool calls and their results. With the wrong format, the tab shows one giant blob, drops turns, or prints `{"type": "tool_use", ...}` literally. Fix the writer and rebuild.